The Claude Files API, which holds uploaded files for use in Messages API requests, has two size limits. A single file can be at most 500 MB. Total storage is capped at 1 TB, and that allowance is counted per organization. The first limit applies to each upload individually, while the second applies to everything the organization has stored.